A program can call the Claude API with no API key written in its code. Authentication is arranged beforehand in the terminal, either by exporting a key or by signing in with the `ant` CLI:

```bash
# Option 1: API key
export ANTHROPIC_API_KEY="sk-ant-..."

# Option 2: CLI sign-in
ant auth login
```

If `ANTHROPIC_API_KEY` is set, the Anthropic SDK uses it; otherwise the CLI sign-in credentials apply automatically. This is why the quickstart's client constructors have empty parentheses: Go's `anthropic.NewClient()`, C#'s `new AnthropicClient()`, TypeScript's `new Anthropic()` and Python's `anthropic.Anthropic()`.